A lab head is satisfied that a project is feasible, but a colleague has asked how much it would matter if it worked, and she has no crisp answer.

Phase 4 (Impact Assessment) of the complete workflow in the scientific-problem-selection skill of Anthropic's Bio-Research plugin takes up that question, using Skill 3 over about 2-3 days. It categorizes the project type and selects an appropriate optimization function, a two-axis measure for judging the project. It scores the project on both axes, compares it to benchmarks, articulates value system alignment and develops a communication strategy for different audiences. The result is a 2-page Impact Assessment Document.

The phase's literature search, Literature Integration Point 3, identifies high-impact exemplars in her field, analyzes their framing and evaluation, benchmarks her project's potential impact and clarifies field expectations.